Attaching a Bundle and detaching a Bundle are Claude Tag API requests that control whether a Bundle is linked to a Slack channel or Slack workspace. Neither request changes the settings of that channel or workspace. The Claude Tag API is in beta and is available to Claude Enterprise organizations only.